**What should I name the environment variable that holds my Claude key? I'd normally make something up and read it in my script.**

Name it `ANTHROPIC_API_KEY`. Both the Claude SDK and the CLI look for that exact variable and read it automatically, so your script doesn't need its own step to fetch the value. The value is your Developer API key, the secret created in the Claude Console that lets code call Claude through the Claude API. In a bash shell, set it like this:

```bash
export ANTHROPIC_API_KEY="sk-ant-..."
```

Replace `sk-ant-...` with your full key. This command covers the current shell session, so run the SDK code or the CLI from that same session.